Priya manages a product launch, and her to-do list arrives in fragments all day: compare competitor pricing, draft an announcement, tidy a feature list. She has been opening a separate chat for each job and checking the tabs one by one before she runs for her train.

The new version of Claude projects, which is in beta and rolling out in stages, suits this way of working. In it, a project is one conversation. Priya says what she needs as each thought comes to her, and Claude breaks the work into parallel threads that run in the cloud.

She doesn't have to inspect every thread for status, because Claude tells her what's done and what's waiting on her. Since the threads run in the cloud, they keep going when she closes her laptop for the commute.